Claude Platform's task budgets feature (beta, header `task-budgets-2026-03-13`) lets a developer state how many tokens a supported model such as claude-opus-5-5 has for a full agentic loop. The figure is advisory. As the model works, it receives a running countdown of the tokens left, uses that number to decide which work comes first, and brings the task to an orderly close as the budget is consumed. That close can take the form of a summary of findings or a progress report, in place of an action that breaks off partway through.